**The upstream skill changed on GitHub, but reapplying did nothing. Bug?** *My agent file points at a branch URL, so I figured each `ant apply` would fetch the latest.*

That is the intended behavior. When a skill reference is a GitHub URL, `ant apply` (the `ant` CLI command that syncs Claude API resources with files) downloads that directory, uploads it, and pins it to the commit it resolved. The pin holds until you ask for a newer commit:

```bash
ant apply --upgrade
```

The URL has the form `https://github.com/<owner>/<repo>/tree/<branch>/<dir>`, and it can point at, for example, a directory of Anthropic's open-source skills repository at github.com/anthropics/skills. If the repository is private, set `GITHUB_TOKEN` before running the command.